`-print-env` is an option of the terminal login command for a self-hosted Claude Managed Agents server. Adding it causes the command to print a single sign-on token, which an administrator or an agent's creator can then use for requests such as pausing that agent. The login command also needs to know where the server is: give it either the server's `https://` address or a port forward to `127.0.0.1`.